The operational sequence on the Zoom plugin's macOS Lifecycle Workflow page is a numbered list of six steps for a Zoom Video SDK app. Its first step reads "Request token from backend." Initializing the SDK comes second, so the token request to the backend happens before the SDK is initialized. The Zoom plugin is a partner-built Claude plugin for planning, building and debugging Zoom integrations.